`claude-mythos-5-1` and `claude-mythos-5-2` belong to a group of ten Claude models that support an API-side retry on another model after a refusal. The other eight are `claude-fable-5`, `claude-fable-5-1`, `claude-fable-5-2`, `claude-opus-5`, `claude-opus-5-5`, `claude-opus-5-6`, `claude-sonnet-5-5` and `claude-sonnet-5-6`. The feature they share runs in beta on the Claude API and on Claude Models on Google Cloud (Anthropic managed), and it is called server-side fallback.